A developer who is building an AI application or agent, or who is integrating with an existing one, can spend less time and deal with less complexity by adopting a standard for the connection to external systems. Lower development time and complexity is the benefit that developers get from the Model Context Protocol, the open-source standard known as MCP.